An organization that wants help building its AI strategy and rolling Claude out across its teams can turn to a consulting partner or system integrator, for example Accenture, Boston Consulting Group or Deloitte. Those firms belong to the Claude Partner Network. As Anthropic announced on September 23, 2026, customers connect with them through the Claude Marketplace, under the option it calls scaling with service partners.